Lower prices and newer knowledge are two differences a developer meets when leaving Claude Opus 4.8 ($5 / $25 per million input / output tokens, Jan 2026 cutoff) for Claude Opus 5.6 ($4 / $20, Oct 2026 cutoff). The limits stay put at 1M tokens of context and 128K of synchronous output. The Claude API default for effort, the parameter that steers thinking, goes from `high` to `medium`, and Claude Opus 5.6 keeps its adaptive thinking always on.